**Q: Tunnels API on Claude Platform: any special header needed?**

Yes. Every request to the Claude API's Tunnels API requires this beta header:

```
anthropic-beta: mcp-tunnels-2026-06-22
```

That covers Get Tunnel (`GET /v1/tunnels/{tunnel_id}`), the endpoint that fetches one MCP tunnel by its ID. The header's name is `anthropic-beta` and the value to send is exactly `mcp-tunnels-2026-06-22`. With curl, add it as `-H 'anthropic-beta: mcp-tunnels-2026-06-22'` next to your authentication header.

The Tunnels API is in research preview, which is the stage this header goes with, and the API may change without a deprecation period.